**Q: Leaving versus ending a web Zoom Video SDK session: same call?**

Same method, different argument. `await client.leave(end)` leaves the session, and passing `true` ends it for all participants, which only the host can do. The Session Join Pattern example in the Zoom plugin, a partner-built Claude plugin in Anthropic's knowledge-work-plugins repository, defaults `end` to `false`, so a plain call just leaves. After a successful leave, it runs a cleanup function that sets the stream to null and carries a comment to remove event listeners and clear the UI. If leaving fails, the example logs the error.

```javascript
async function leaveSession(end = false) {
  try {
    await client.leave(end);
    cleanup();
  } catch (error) {
    console.error('Leave error:', error);
  }
}

function cleanup() {
  stream = null;
  // Remove event listeners, clear UI, etc.
}
```